**Questions and Answers on the Schwab Advisor Services Connector for Claude**

*What is it, and who may use it?*
It is a connector in the Claude marketplace that connects Schwab Advisor Center® information to Claude. Advisors who custody with Schwab Advisor Services are its audience, and it is for professional use only.

*How does a firm get started?*
The firm contacts Schwab at 1-800-647-5465 (option 4) to begin the activation process.

*Whose approval is needed?*
Approval of the firm's activation must come from a firm principal.

*How many tools does the connector list?*
There are 24, and each name starts with `schwab-as-`. Nine are get tools, such as `schwab-as-get-positions-detail`. Fourteen are list tools, such as `schwab-as-list-accounts`. The remaining tool is `schwab-as-diagnostic-ping`.

*Which tools list preferences and authorizations?*
Four list tools cover them: `schwab-as-list-costbasis-preferences`, `schwab-as-list-document-preferences`, `schwab-as-list-preferences-and-authorizations` and `schwab-as-list-standing-authorizations`.

*Does Schwab endorse the AI tools that receive the data?*
No. The connector's listing states that third-party providers and AI tools are independent from Schwab, and that Schwab does not operate, supervise, endorse or recommend them.

*Where can an advisor read more of Schwab's terms?*
Additional disclosures, terms and information are at SchwabAdvisorCenter.com.